The chief operating officer of a mid-sized biotech wants to try AI but cannot tell whether the company should start big or small. Her board asks where the organization actually stands today.

Anthropic's Enterprise AI Transformation Guide for Life Sciences offers a self-assessment for this moment, the Life Sciences AI Adoption Index. It is meant to be completed before the first pilots, because the guide holds that successful adoption begins with an honest assessment of where an organization stands.

She rates the company on each dimension of the index, such as executive commitment or data infrastructure, by matching it to one of three described levels: Building foundation (1–2 points), Growing capability (3–4 points) or Transformation ready (5–6 points). The total then points to a recommended starting point.